Tomasz, a site reliability engineer at a retail chain, has months of nightly batch logs and a repository with ten years of commits. He asks whether either is useful to a team about to assess the old inventory system.

Both are, and the code-modernization plugin's modernize-preflight command asks about them in Check 5, Optional context. The first question is about production telemetry: whether an APM MCP server is connected, or whether batch logs and runtime exports are available. Having it enables the runtime overlay in the plugin's `assess` command. The second question is about version control: whether `legacy/$system`, the folder holding or linking to the legacy code, is under git with real history. That matters because change frequency sharpens risk ranking.

As the check's name says, both inputs are optional. Tomasz's batch logs answer the first question, and his git history answers the second.